# Postmortem: a data-cleanup session cost more than planned

This fictional review concerns one session in Claude Managed Agents, a beta that needs the `managed-agents-2026-04-01` header.

## Summary

A cleanup agent produced incomplete output, and its list cost (consumption priced at public list rates) passed the team's $5 target. The session had no budget.

## Why the guard missed it

The team's watcher listened for `session.usage` events and was meant to stop the session at $5. Its author assumed that the event arrives periodically. It doesn't follow a timer: a session emits it right before going idle, whatever the stop reason, and when a thread pauses at a session budget. Without a budget, the watcher's first snapshot came as the session went idle.

## How the cause was found

An engineer first checked for `session.error` events, the channel through which a session reports errors. She then opened the session viewer in the Claude Console and selected the Inspector's **Tools** tab, which shows each tool's failures. One tool had failed on most calls, which accounted for the incomplete output.

## Actions

* **Set a session budget.** This is the recommended spend limit, preferred over watching usage and stopping the session from application code. It is a hard dollar cap at public list rates, and its amount is written in cents, so "500" means $5. The platform prices consumption continuously, and when list cost reaches the cap, each thread is paused before its next model request.
* **Keep `session.usage` for reporting.** It is available on the stream and in the event history, so totals need no polling.
* **Add logging instructions to the system prompt**, so that the agent summarizes what it did and what it found.